The founder of a small consultancy set up the company's Claude Team plan and holds its Primary Owner role. She is stepping back from daily operations and wants her business partner in charge, perhaps with the two of them sharing the role for a while.

Sharing isn't an option, because a Claude Team or Enterprise organization has only one Primary Owner. The role can be transferred, and the current Primary Owner is the one who does it:

1. Click the Role dropdown next to the partner's name and select "Primary Owner."
2. In the modal that opens, type the partner's email address to confirm the transfer.

Completing these steps moves the role to the partner, so the founder should go ahead only when she is ready to stop being Primary Owner.